# How to Get an iOS Zoom Meeting SDK App Joining Meetings

These steps follow the practical guidance in "Meeting SDK (iOS) Pointers," a reference page of the `meeting-sdk` skill in the partner-built Zoom plugin for Claude, kept in Anthropic's knowledge-work-plugins GitHub repository.

**Step 1: Keep the default UI at first.** The Zoom Meeting SDK can run with its default interface or a customized one. The pointers page advises staying on the default UI until basic join and start work, where join means entering a meeting and start means beginning one.

**Step 2: Confirm the permission flows.** Check that the flows for camera permission and microphone permission behave as intended in the app.

**Step 3: If a join fails, capture three things.** The page's debugging list is:

- the SDK version;
- the return codes from init (initializing the SDK) and from join;
- any confusion between the meeting number and the meeting UUID, which are different identifiers.

**Step 4: Check the API before trusting a wrapper or sample.** Code from a wrapper or a sample project may not match what the iOS Meeting SDK currently offers. The page says to confirm the current API surface in the iOS reference map before assuming wrapper or sample parity, meaning before assuming that they match it:

```
../ios/references/ios-reference-map.md
```

The path is relative to the pointers page, which is the file `references/ios.md` inside the `meeting-sdk` skill.

**Step 5: Move on to custom UI.** Once basic join and start succeed on the default interface, the condition for staying on it has been met and customization can begin.